**Our agent has several custom tools, and their output often contains links. Am I right that web_fetch may follow all of those links unless we restrict it in `anthropic_beta_agent`?**

That's right as far as URL sources go. In the Anthropic Terraform provider's `anthropic_beta_agent` resource, `web_fetch.url_sources.client_tool_results` determines which custom tools' results contribute URLs that the web_fetch tool may fetch, and its default is "all".

To restrict it, you have three other choices: "none", an `only` list naming the tools whose results contribute, or an `except` list naming the tools whose results do not. Each name in either list must be a custom tool in the same `tools` array of the agent. The full path is `tools.agent_toolset_20260401.configs.web_fetch.url_sources.client_tool_results`.